**Q: My Settings > Developer MCP server works fine locally but is missing from my SSH session to a Linux box. The command starts with `/Applications/`. Why?**

That path is the cause. In an SSH remote session, a local server that you added under **Settings > Developer** in Claude Desktop runs on the host. When the host runs Linux or macOS, Claude Desktop leaves out any such server whose command is a path under a macOS or Windows folder, for example `/Applications/` or `C:\`. The rule applies to macOS hosts as well as Linux ones, so an `/Applications/` command is also left out when the machine you connect to is a Mac.